Version 2.1.31 of Claude Code, Anthropic's agentic coding tool, improved its PDF and request size error messages to show the actual limits: 100 pages and 20MB. It added a session resume hint on exit, which shows how to continue the conversation later. It also removed Anthropic API pricing, which the changelog calls misleading, from the model selector for users of the third-party providers Bedrock, Vertex and Foundry.